A marathon-training coach app on Claude Fable 5.1 throws away last month's messages and keeps this week's. Because the model has preserved thinking, it checks resent thinking blocks against the conversation that produced them (the prefix check). After the cut, this week's thinking fails. The same happens after a summary your code wrote, or after pausing after compaction at a token threshold.

Two remedies exist. The first removes both thinking block types from each kept turn and keeps every other block, shown here in Python for a stored `response`:

```python
kept = [b for b in response.content
        if b.type not in ("thinking", "redacted_thinking")]
```

The second sends this setting, which needs the `thinking-binding-controls-2026-08-01` beta header, on every request that includes those turns:

```python
thinking={"type": "adaptive",
          "block_binding": {"prefix_mismatch_behavior": "drop_block"}}
```

Both have the same cost: Claude reads those turns without their thinking, and output tokens can increase.